An IT administrator at a mid-sized architecture firm noticed that staff laptops were holding on to conversations nobody had opened in months, and she wondered whether she could set a limit instead of asking everyone to tidy up by hand. Her firm runs Claude Desktop on third-party (3P), the setup in which model inference goes through a provider the organization configures.

Anthropic's changelog entry of Sep 10, 2026 announced what she needed: auto-deletion of idle sessions in Claude Desktop on third-party (3P). Admins can now choose how many days idle sessions stay on people's devices before they're deleted. The choice is made per kind of session, through chatSessionRetentionDays, coworkSessionRetentionDays or codeSessionRetentionDays, each set to a number of days. Any kind whose setting she leaves unset keeps its sessions.